**Q: To trace which parts came off a given work order in claude-for-manufacturing, the consolidated dataset is the place to look, not the raw export. Correct?**

Correct. The consolidated dataset, the working file that the `data-consolidate` skill emits, is authoritative for the join. It is the only place where sources are matched on the six join keys, normalized through the documented ladder of key-cleanup steps, and their failures classified into the eight mismatch classes. Any question about which records go together is answered there and nowhere else: which parts came off which work order, where a suspect quantity physically sits, what a lot traces to. The plugin's contract warns that going back to a raw export for these questions reproduces the join by hand, which is the manual work `data-consolidate` exists to end.